A backend engineer has spent the afternoon in Claude Code's terminal making small edits, and her session's effort setting suits that work. Then she hits one hard bug in a queue worker and wants Claude to think much harder about it, just this once, without having to change the setting and remember to change it back afterward.

Claude Code has a keyword for this. Typing ultrathink in the terminal (the CLI) can raise that single turn to xhigh effort on supported models. The session's effort setting is left as it was, so later turns are unaffected. She includes the word in her prompt:

```
ultrathink why does the worker drop jobs after a restart?
```

When the keyword takes effect, the terminal's spinner says it is thinking with xhigh effort.